A junior auditor spends his afternoon writing yet another email telling a client that the file they sent is wrong, and he wonders how much of the year goes to this. Anthropic's case study on Armanino put numbers on that chore as it stood before the firm's Claude-powered request tool. When clients sent incorrect documents, auditors wrote rejection emails by hand, and a senior auditor often had to review them. Each rejected item took 10-15 minutes, and a typical audit had 50-75 rejected items. Across thousands of audits each year, the case study called this a substantial time sink and source of frustration, and described the process as stressful for both auditors and clients.